"Explain March" was all Nadia typed, and she had to rework the result. A stronger request to Claude states the reader and format, the sources to use and cite, and the handling of gaps. In her Variance review project, which holds the template and export, she sends this, adjusting month, cost center, and threshold:

```
Draft the March variance commentary for Commercial operations, cost center 410. Our controller reviews it before Thursday's staff meeting. Make it a doc I can share with the controller to edit.

Build it from the budget-vs-actuals export in this project, in the order of our commentary template. Explain every variance over 10% or $10,000, and cite the export row for each figure.

Where the data doesn't explain a variance, or the budget owner still has to confirm something, mark it "To confirm" instead of filling it in. List the assumptions you made at the end.
```